Whenever a coach clicks "Analyze" in a swim club's training app, the backend should hand an agent its instructions with as few requests as possible. Self-hosted Claude Managed Agents can create the session and deliver the opening message in one request. In the Python SDK's beta namespace, `initial_events` carries a `user.message` event whose `content` is a list of blocks:

```python
import os

from anthropic import Anthropic

client = Anthropic()

session = client.beta.sessions.create(
    agent=os.environ["AGENT_ID"],
    environment_id=os.environ["ENVIRONMENT_ID"],
    initial_events=[
        {
            "type": "user.message",
            "content": [
                {"type": "text", "text": "Rank this week's lap times."}
            ],
        },
    ],
)
print(session.id)
```

The client reaches the club's server through `ANTHROPIC_BASE_URL` and `ANTHROPIC_API_KEY`. The printed ID starts with `sesn_`, and the agent begins right away, with no further send. Built-in tools such as `bash` run on a worker that serves the chosen environment.